**The Abbreviation List in Anthropic's Clinical Trial Protocol Skill**

Anthropic's life-sciences GitHub repository contains a clinical trial protocol skill, a workflow for generating protocols for drugs or medical devices. Its Step 4 file, `04-protocol-operations.md`, covers the operational and statistical sections, and subsection 10.14 deals with abbreviations. Claude is told to produce a comprehensive list, in alphabetical order, of every abbreviation the protocol uses. The target length is about 30 lines, and each entry takes the form "Abbreviation | Full Term". The skill supplies example entries as a starting point, but the finished list has to be specific to the protocol being written.

Several of the examples concern safety. AE stands for Adverse Event, SAE for Serious Adverse Event, and SUSAR for Suspected Unexpected Serious Adverse Reaction. CTCAE is the Common Terminology Criteria for Adverse Events, MedDRA is the Medical Dictionary for Regulatory Activities, SOC is System Organ Class, and DSMB is Data Safety Monitoring Board.

A second cluster belongs to statistics and study design. It includes ANCOVA (Analysis of Covariance), MMRM (Mixed Model for Repeated Measures), ITT (Intent-to-Treat), PP (Per-Protocol), HR (Hazard Ratio), OR (Odds Ratio), CI (Confidence Interval), PRO (Patient-Reported Outcome) and SoA (Schedule of Activities).

Clinical and laboratory terms form a third group. ALT expands to Alanine Aminotransferase and AST to Aspartate Aminotransferase. ANC means Absolute Neutrophil Count, CrCl means Creatinine Clearance, and LVEF means Left Ventricular Ejection Fraction. The examples also give QTc as Corrected QT Interval, ULN as Upper Limit of Normal, and WOCBP as Women of Childbearing Potential.